**When nobody remembers which notebook made the agent**

The recipe-scaling helper at a meal-kit company was created months ago from a notebook cell, and its settings are not tracked anywhere in the repository. The team wants the definition to live beside the rest of their code.

For Claude Managed Agents, the recommended approach is to keep agent and environment definitions as version-controlled files and sync them with the `ant` CLI's `ant apply` command. The CLI then handles creating and updating, while the application only starts sessions with the stored agent ID.

The Python SDK calls `client.beta.agents.create` and `client.beta.environments.create` still have a place. They serve situations where agents or environments must be provisioned programmatically. A fixed helper like this one does not need that, so files and `ant apply` fit. Where in-code creation is used in production, it goes in setup, never in the request path.